Hundreds of emails reach a bakery that ships nationwide, and its manager fears missing an unhappy customer or a card payment that never cleared. The business-pulse skill in Anthropic's small-business plugin covers both when it flags risks for its one-page business snapshot. It has Claude flag mail threads that are marked urgent or that contain the words "escalation," "complaint," "cancel," or "refund." It also has Claude flag failed or pending PayPal, Square or Stripe transactions, but only those above the threshold set in the skill's `reference/thresholds.md` file, which is 200 in the business's currency. A stuck payment of 350 in the bakery's currency would therefore be flagged, while a pending charge of 40 would fall under the cutoff.